Claude Enterprise cost and usage reports can contain `null` in three fields: `model`, `product`, and `context_window`. The change was announced on December 22, 2026 and covers data from November 1, 2026 (UTC). It applies to the Usage and Cost Analytics API and to the Claude Enterprise Analytics API alike. Integrations that read these reports should be updated to accept `null` in each of the three fields.